Dmitri, a platform engineer at a logistics company, has been asked to script how Claude Code is set up for the organization's developers. Before writing anything, he wants to know where those controls live in Python and how they are divided up.

They sit in a beta namespace of the Anthropic Python SDK, `client.beta.organization.claude_code.managed_settings`, which covers Claude Code managed settings. It has three sub-resources: `configuration`, `rbac_groups` and `rbac_group_default`. RBAC stands for role-based access control.

```python
def managed_settings_resources(client):
    ms = client.beta.organization.claude_code.managed_settings
    return ms.configuration, ms.rbac_groups, ms.rbac_group_default
```

All three are served under /v1/organizations/claude_code/managed_settings/, followed by the sub-resource's name. Dmitri uses `rbac_groups` for the settings of a particular group, identified by its ID. The `configuration` and `rbac_group_default` sub-resources each offer `retrieve()` and `update(**params)` and need no ID.